A landscaping contractor never knows how much money he has until month end. He will sit through a setup, but he wants to see real numbers before answering questions about his company.

The happy-path sequence of smb-onboard, the onboarding skill in Anthropic's Small Business plugin, puts results ahead of the interview. Claude runs the `cash-flow-snapshot` skill immediately after the bookkeeping ledger connects. It then connects a second tool, mail of the owner's choice, and only after that starts the business interview.

In the example transcript, a made-up hardware store owner connects Xero, and Claude pulls her last 30 days of cash flow: AUD 4,200 net cash in and AUD 6,100 in outstanding invoices. Claude explains that email lets it cross-reference those invoices with the threads when she wants to chase a payment. She picks Gmail, and the interview follows.